**Installation settings and `plugin_not_available` in Claude Tag**

Installation settings can cause `plugin_not_available` when you add a plugin to a Bundle through the Claude Tag API (beta, Claude Enterprise only). The request fails with `400` if a group of members has its own setting for the plugin, or if an administrator set the plugin to `not_available`. It also fails when the plugin lacks an organization-wide setting and an administrator set its marketplace's default to `not_available`. A setting that shows `not_available` only because nobody chose one doesn't prevent the addition.